The owner of a chess coaching service reasons that his students never blur their backgrounds or share their screens. He asks his developer to cut those parts out of the Zoom integration so the app gets smaller.

The developer has to refuse. According to the SDK Size Optimization guide in the Zoom plugin (Anthropic's `knowledge-work-plugins` GitHub repository), Zoom does not currently offer modular SDK downloads or feature exclusion. All features are compiled together, so the virtual background module, the screen sharing module and every other bundled feature stay in the SDK. The guide quotes a Zoom Developer Forum post from August 2024: "There are no new updates regarding reducing size of SDK".

The methods that the guide does recommend reduce CPU architectures instead of features: ABI (architecture) filtering and App Bundles on Android, and automatic App Thinning on iOS.